**Refusal fallbacks in brief**

Refusal fallbacks are a beta, opt-in feature of the Claude Messages API for requests that safety classifiers on `claude-fable-5-2` (Claude Fable 5.2) decline. Such a decline is not an HTTP error: the status is 200 and `stop_reason` is `"refusal"`. When the request includes the `fallbacks` parameter and its `anthropic-beta` header, a policy decline causes the API to run the same request again on the fallback model, within the same call. When they are absent, the request stops there.